**Q: Passkey removed from a Claude user's account. Which activity type, and how do I tell which passkey?**

Filter the Claude Compliance API's activity feed for `step_up_credential_revoked`. It is recorded when a passkey for confirming sensitive actions is removed from a user's account.

```
GET /v1/compliance/activities?activity_types[]=step_up_credential_revoked
```

The `credential_id` string tells you which one: it identifies the removed credential and has a form like `"sucr_..."`. The `step_up_credential_enrolled` activity, logged when a user enrolls a passkey for sensitive actions, has a field of the same name that identifies the credential being enrolled. A revocation record also includes an `actor` and an optional `created_at`.